The local and remote session endpoints of Anthropic's Compliance API, which return session transcripts, have different maturity depending on the product. They are stable for Cowork, Claude Code, and Claude for Microsoft 365 sessions. Coverage is in beta for sessions in Claude Science, in the Claude add-ins for Google Docs, Google Sheets, and Google Slides, in Claude in Chrome, in Claude Tag, and in the new projects experience.